Moving a conversation to a second model after a refusal raises a billing question: is the prompt-cache write charged again? On Claude Platform, where safety classifiers on some models can decline a request, the retry can be billed as though the second model had handled the conversation from its beginning, so you avoid paying for the cache write two times. This billing treatment is called fallback credit.